**When to use process steps**

Process steps are specific steps that a prompt gives Claude to follow before its final response. They are particularly valuable in four kinds of situation:

- Troubleshooting complex problems
- Decision making scenarios
- Critical thinking tasks
- Situations where Claude should consider multiple perspectives

They can be used together with quality guidelines, which describe the attributes the output should have.